Credential problems with Amazon Bedrock, Google Cloud's Agent Platform or Microsoft Foundry can surface in Claude Code under four messages. Two of them mention loading: `Could not load credentials from any providers` and `Could not load the default credentials`. The other two are `CredentialUnavailableError` and `ChainedTokenCredential authentication failed`. Any of these directs troubleshooting to the provider credentials.